**The proxy went down and a coding session kept browsing**

During a proxy outage, Carlos, a security engineer, sees a developer's laptop reach a host that the company's PAC (proxy auto-configuration) script sends only through the proxy. The traffic comes from a local Code session in Claude Desktop on 3P (third-party).

A local Code session can run with no proxy when all of these hold:

1. The PAC script answers with one proxy and `DIRECT` for both the inference endpoint and an ordinary website.
2. That proxy accepts no connection.
3. The inference endpoint accepts a direct connection.

The session then connects directly to every host, including hosts that the script sends only through the proxy. Carlos's script offers `DIRECT` as a fallback for nearly everything. To keep Code sessions behind the proxy, he leaves `DIRECT` out of the script's answer for the inference endpoint.